# Troubleshooting: Claude Code requests fail on Opus 4.8 with fast mode on

**Symptom.** A Claude Code session on the Anthropic API uses Claude Opus 4.8, fast mode (the faster, higher-priced configuration toggled with `/fast`) is on, and the API rejects every request.

**Cause.** Fast mode for Opus 4.8 was deprecated on October 30, 2026, and removed on November 30, 2026. Opus 4.8 with fast mode on is no longer an accepted combination.

**Why it can appear after a model switch.** Moving to most unsupported models, such as Opus 4.7, turns fast mode off automatically. Opus 4.8 is handled differently. Fast mode stays on through a switch to it. If fast mode had turned off earlier, it comes back on when your saved preference is on and per-session opt-in, the configuration that resets fast mode each session, isn't set. A path from Opus 5.5 to Opus 4.7 to Opus 4.8 can therefore end in failing requests, even though fast mode was off on Opus 4.7.

**Fix A: keep fast mode.** Switch to Opus 5.5, which requires Claude Code v2.1.280 or later:

```text
/model claude-opus-5-5
```

If fast mode had turned off along the way, it returns on a supported Opus model when your saved preference is on. With per-session opt-in, run `/fast` to enable it again.

**Fix B: keep Opus 4.8.** Drop to standard speed:

```text
/fast off
```

Disabling fast mode does not change your model, so the session remains on Opus 4.8. Changing models is a separate action done with `/model`.